The statistical-analysis skill, part of the data plugin in Anthropic's anthropics/knowledge-work-plugins repository, tells Claude to be careful about applying group-level findings to individual cases. Its reason is that aggregate trends, meaning patterns measured over whole groups, may not hold for the individuals within those groups. The instruction sits under the heading "Ecological Fallacy", the name for the mistake of reading a group result as a statement about individuals.